**What a Terraform teardown takes along with a workspace or service account**

Developer API keys don't survive their workspace's teardown: they're archived permanently when `terraform destroy` archives the `anthropic_workspace`. Service account keys meet the same permanent end alongside their `anthropic_service_account`. In the Anthropic Terraform provider, permanent archiving is also what happens to an `anthropic_federation_issuer` and to an `anthropic_federation_rule`. An OpenTelemetry destination is deleted instead of archived, through `anthropic_telemetry_destination`. All of this assumes deletion protection isn't on, since it makes destroy stop with an error.